`mcp_client.py` is the Python file holding the Model Context Protocol (MCP) client in the Claude Academy course "Introduction to Model Context Protocol". Its client has two main components. The first is the MCP Client, a custom class that the developer writes to make the session easier to use. The second is the Client Session, which is the actual connection to the MCP server and comes as part of the MCP Python SDK.